**Two of my teammates both want to call their Claude API memory store "Research". Don't names have to be unique in a workspace, so one of them will get rejected?**

No. Memory store names aren't required to be unique within a workspace, so two stores called "Research" can coexist. What tells them apart is each store's unique `id` (`memstore_...`), which is the value you use when attaching a store to a Managed Agents session.

The rules that do apply to `name` on the beta `POST /v1/memory_stores` endpoint are simple: it's a human-readable string, it must be between 1 and 255 characters, and it can't contain control characters.